# The metrics that Claude Code exports

Claude Code reports its activity as eight OpenTelemetry metrics. Each one includes the standard attributes, which are the session, user, and organization labels shared across exports. Five of the metrics are counts and carry no unit: `claude_code.session.count`, `claude_code.lines_of_code.count`, `claude_code.pull_request.count`, `claude_code.commit.count`, and `claude_code.code_edit_tool.decision`. The remaining three have a unit string: `claude_code.cost.usage` is in `USD`, `claude_code.token.usage` in `tokens`, and `claude_code.active_time.total` in `s`.

Those unit strings disappear in one configuration. When `OTEL_METRICS_EXPORTER` lists `prometheus` and nothing else, Claude Code omits them so that the scrape remains valid Prometheus text format. The metric names stay the same, and a combined list such as `otlp,prometheus` keeps the units.

The session counter rises at the start of each session. Its `start_type` attribute is `"fresh"`, `"resume"`, `"continue"`, or `"agents_view"`. The last value identifies the `claude agents` dashboard process, a local UI that the user launches, which is not a conversational session. Filtering on that value separates UI launches from conversations.

Three counters describe the work produced. The lines of code counter rises when code is added or removed. Its `type` attribute is `"added"` or `"removed"`, and its `model` attribute names the model that made the change, for example "claude-sonnet-5". The pull request counter rises when Claude Code creates a pull request or merge request, whether through a shell command or an MCP tool. The commit counter rises when git commits are created via Claude Code.